**Q: When I pass `model: "sonnet"` to `callAgent` in the email-agent demo, I get the latest Sonnet automatically, correct?**

No, the names map to fixed model IDs. The Listeners Specification of the email-agent demo in Anthropic's claude-agent-sdk-demos repository was written for older Claude models dated 2024 and 2025. Its TypeScript `callAgent` method, which listener scripts use to get structured answers from Claude, translates the `model` option with this table:

```typescript
const modelMap = {
  opus: "claude-opus-4-20250514",
  sonnet: "claude-sonnet-4-20250514",
  haiku: "claude-3-5-haiku-20241022"
};

const model = modelMap[options.model || "haiku"];
```

So `"sonnet"` sends the request to `claude-sonnet-4-20250514` and `"opus"` to `claude-opus-4-20250514`. When you give no model, `callAgent` uses `haiku`, which here means `claude-3-5-haiku-20241022`.